The Vi-CELL BLU cell counter has its own mapping table in the field classification guide of the instrument-data-to-allotrope skill (Bio-Research plugin), which pairs instrument fields with Allotrope Simple Model (ASM) fields. Sample ID becomes `sample_identifier`, Analysis date/time becomes `measurement_time`, and Analysis by becomes `analyst`. Viability (%) maps to `viability`. Viable (x10^6) cells/mL maps to `viable_cell_density` and Total (x10^6) cells/mL to `total_cell_density`. Cell count maps to `total_cell_count`, and Viable cells maps to `viable_cell_count`.